**Quick compatibility check before I write a proposal: mobile client in React Native, test suite on Jest 27. Any blockers with `@anthropic-ai/sdk`?**

Yes, both items are outside what the Anthropic TypeScript SDK supports. React Native is not supported at this time, so the mobile app can't rely on `@anthropic-ai/sdk` for its Claude API calls.

Jest support begins at version 28, which means the suite on 27 needs an upgrade. Check the test environment while you're there. The SDK works under Jest's `"node"` environment, and `"jsdom"` is not supported at this time. Tests that exercise the SDK should therefore run on Jest 28 or greater with `"node"` selected.